Developers who want several cooperating Claude agents to finish sooner can start from existing code. The approach is to tell the agents that time matters and to show elapsed time on every request. In Anthropic's own elapsed-time measurement of a team, helpers were seldom started by the lead agent. The working example lives in the `anthropics/claude-cookbooks` repository at `patterns/agents/latency_multi_agent.ipynb`, a Claude Cookbook recipe named "Multi-agent teams under latency pressure and budgets".